For years, a community radio station's show-notes script has been a bash file that calls the Claude API with curl and an API key. A volunteer wants it to use his `ant` CLI login, so he pastes the login's token where the key used to be and leaves the `x-api-key:` line otherwise intact.

That puts the token on the wrong header. The login produces an OAuth token, and Claude API OAuth tokens go on `Authorization: Bearer`, not `x-api-key:`. Converting a raw curl or httpx script from an API key is a header change rather than a key swap. He removes the `x-api-key:` header and adds this one:

```sh
-H "Authorization: Bearer $(ant auth print-credentials --access-token)"
```

The `--access-token` flag prints the bare token. The `anthropic-version: 2026-10-21` and `content-type: application/json` headers go along as usual.